# A conversation before linking cloud accounts

Priya and Tom work on a platform that sends Claude user profile IDs, one per end customer, to Amazon Bedrock and to Claude Models on Google Cloud (Google managed). Those accounts have to be linked to their Anthropic organization for Anthropic programs to take effect.

**Tom:** I'll link everything in the Verification Portal today. If something looks wrong, we unlink.

**Priya:** We can't unlink an AWS account or a Google Cloud project ourselves. Linking can also end access Anthropic already gave it. A data retention exemption is one example.

**Tom:** How do we handle that?

**Priya:** Find out whether any account or project already has access of its own. If one does, we ask our Anthropic account team before linking it.

**Tom:** So the risk is losing access.

**Priya:** On Claude Models on Google Cloud (Google managed) it can go the other way too. Once our company accepts terms for zero data retention, or ZDR, the link can give ZDR to every end customer in that project.

**Tom:** And on AWS?

**Priya:** There the question is where the link begins. If we want ZDR or Enterprise Frontier Safeguards for an AWS account, we always start its link from AWS and not from the portal. The account team tells us how.

**Tom:** Suppose a single end customer applies for ZDR. Do we give it to them once they say they've applied?

**Priya:** First we check that their data retention exemption is `active`. That check comes before we give them ZDR.